**Reading an issuer's settings and polling state after an update**

After editing a trusted OIDC identity provider (a federation issuer) through the Claude API, the caller can read its state from the response. Polling details sit in `jwks_polling_disabled_at` and in `poll_status`, which contains `consecutive_failures`, `last_fetched_at` and `next_poll_at`. Settings appear as `name`, `issuer_url`, `jwks`, `check_jti` and `max_jwt_lifetime_seconds`, alongside `archived_at` and an `id` like `fdis_01SDCCSbTxrXDpWc1phhtcfK`. These fields, among others, make up `BetaFederationIssuer`, the object that a successful call to the beta Update Federation Issuer endpoint sends back.